**Shortest correct way to filter all Claude models by a capability? Python now, TypeScript next sprint.**

Use a list comprehension straight over `client.models.list()`. That call returns a page object, and iterating it auto-paginates, meaning further pages are fetched for you as the loop advances. Don't use `.data` for this. A Python example that keeps the models with vision support:

```python
vision_models = [
    m for m in client.models.list()
    if m.capabilities and m.capabilities.image_input.supported
]
```

The first condition skips any model whose `capabilities` is `None`. When you move to TypeScript, the SDK has the same method names for the Models API, `client.models.list` and `client.models.retrieve`, and it also auto-paginates on iteration.